**Q: I typed my address into the Claude Console login page and want to skip Google entirely. What happens next, and what message should I search my inbox for?**

Once your address is in the email field, click "Continue with email." The Claude Console then sends you an email with the subject line "Secure link to log in to Claude Console," and that message contains your login link. Searching your inbox for that exact subject line is a quick way to find it. Open the link on the same device that requested it and you are taken to your logged-in Console account automatically. Open it on a different device and you get a verification code to enter on the original device instead.